**Decision guide: which mode of the clinical-trial-protocol-skill to run**

The clinical-trial-protocol-skill, from Anthropic's life-sciences repository, writes clinical trial protocols for medical devices or drugs.

*First, does the request fit the skill?* It is intended for requests worded like "Create a clinical trial protocol", "Generate protocol for [device/drug]", "Help me design a clinical study" or "Research similar trials for [intervention]". Developing FDA submission documentation for investigational products also falls within its intended use.

*Second, how far should the work go?* Two modes are on offer.

**Choose Research Only Mode (Steps 0-1) when a survey of existing work is the goal.** Step 0, Initialize Intervention, collects information about the device or drug. Step 1, Research Similar Protocols, finds similar trials, FDA guidance and published protocols. The deliverable is a comprehensive research summary, provided as a formatted .md artifact.

**Choose Full Protocol Mode (Steps 0-5) when a written protocol is the goal.** This mode begins with the same two steps and adds four more:

| Step | Name | What it produces |
|---|---|---|
| 2 | Protocol Foundation | Protocol sections 1-6 (foundation, design, population) |
| 3 | Protocol Intervention | Protocol sections 7-8 (intervention details) |
| 4 | Protocol Operations | Protocol sections 9-12 (assessments, statistics, operations) |
| 5 | Generate Protocol | A professional file ready for stakeholder review |

A request such as "Research similar trials for [intervention]" matches what Steps 0 and 1 do, whereas the twelve protocol sections and the review-ready file come only from the full run.